Claude Desktop v1.52386.3 (2026-09-11) changed how Cowork carries out the automatic move of scheduled tasks to the cloud. The change applied only to accounts where that move had started. After the computer woke, the app waited about a minute before trying, and while the computer was offline it checked again each minute. Earlier versions tried at once and then waited hours after a failed try.